**Q: Our test suite is huge and slow. With the Claude Code Migration Kit's deny rules in place I figure resource problems are fully covered, aren't they?**

Not necessarily. The Claude Code Migration Kit warns that long test commands run by parallel agents exhaust sockets, disk and process limits. Its test deny rules in `.claude/settings.json` reserve re-running tests for the build daemon during Step 6's fix loops, but the kit says heavy suites may need OS-level resource isolation, with cgroups as its example, on top of those denies. It recommends considering that isolation if your suite is heavy. The isolation is an addition to the deny rules, which stay in place.